Bundle repository management through the Claude Tag API, a beta for Claude Enterprise organizations only, controls which GitHub repositories a Claude Tag Bundle opens to Claude in Slack. Three uses suit it: keeping the list of usable repositories under version control, having a pipeline grant or take away a team's repositories, and letting Claude read a repository without writing to it. A change that you make only once belongs in claude.ai, where you edit the Bundle directly.